Marcus created an agent with the model string `claude-opus-5-5`, and his test comparing the returned `model` to that same string keeps failing. The mismatch comes from the response shape. In Claude Managed Agents, the Create Agent request (`POST /v1/agents`, a beta endpoint that needs `managed-agents-2026-04-01` in `anthropic-beta`) accepts either a model string or a configuration object, but the returned agent's `model` is a `BetaManagedAgentsModelConfig` object.

That object holds the model identifier in `id`, plus three settings: `effort` (how hard Claude works on each inference call), `inference_geo` (the geographic region for model inference) and `speed` (the inference speed mode). With the JSON response parsed into a Python dictionary named `agent`, his test should look one level deeper:

```python
assert agent["model"]["id"] == "claude-opus-5-5"
```